**Q: How do revisions work in Runway Agent?**

You ask for them. Runway Agent, the Claude-powered agent at the center of the Runway Creative platform, supports what Runway's Claude Marketplace listing calls "Edit by asking." The user tells the agent what should change, and the agent revises the piece. The examples Runway gives are a punchier opening, a different voiceover and a new look. For instance, if a product video starts too slowly, you can tell Runway Agent that you want a punchier opening, and it reworks the video to match that request.